**User-created skills and Members can create plugins toggles**

The **User-created skills** or **Members can create plugins** toggle is an organization setting that governs skill uploads on Claude Team and Enterprise plans. A person can upload a custom skill to their own account in claude.ai or the Claude desktop app, but on those plans skills must be turned on and this toggle must be on for the organization. If the toggle blocks uploads, the upload choice is missing. An Owner is the person to ask to change the setting.